**Q: I've edited brand copy for years. Does /brand-review in Claude's Marketing plugin only point at problems and leave the rewriting to me?**

A: No, it also supplies fixes. The /brand-review command in the Marketing plugin for Claude reviews content against three references: your brand voice, your style guide and your messaging pillars, which are the core themes of your messaging. Where the content deviates from them, the command flags each deviation by severity and gives specific before/after fixes, so you see the original wording and a corrected version. One use that the plugin's listing names is checking a draft before it ships. Your brand voice and style guide can be configured in the plugin's local settings.